**Q: I assumed `Plugins.Shares` in the Go SDK would let me create and revoke shares for a plugin, but autocomplete shows one method. Am I missing something?**

Autocomplete is right. In the Anthropic Go SDK, the beta resource `client.Beta.Organization.Plugins.Shares` has a single method, `List`, so it can read an organization plugin's shares but has no call to create or delete one.

`List` takes a context, the plugin ID and `anthropic.BetaOrganizationPluginShareListParams`. It sends GET /v1/organizations/plugins/{plugin_id}/shares and returns `*pagination.PageCursor[anthropic.BetaPluginShare]`, a cursor-paginated page of shares, together with an error.

```go
var params anthropic.BetaOrganizationPluginShareListParams
page, err := client.Beta.Organization.Plugins.Shares.List(ctx, pluginID, params)
```